**Resuming an interrupted tool-using turn**

Picking up a Claude API turn that was cut short near a tool call takes two messages on a model such as `claude-fable-5-2`. The interrupted assistant message goes back exactly as it was received, and a `user` message follows it, answering every one of its `tool_use` blocks with a `tool_result`. Leaving the message unedited includes keeping its final `thinking` block, the progress update (beta) that stands in for the unfinished work.